`"drop_block"`, set explicitly as `thinking.block_binding.prefix_mismatch_behavior`, is one of two things that every request in a preserved-thinking test slice carries on the Claude API. The other is the beta header. Preserved thinking is the check that replayed `thinking` blocks match the conversation that produced them. Sending both items turns enforcement on for each request and adds the report to the response.

```http
anthropic-beta: thinking-binding-controls-2026-08-01
```

```json
"thinking": {"type": "adaptive", "block_binding": {"prefix_mismatch_behavior": "drop_block"}}
```